**The cache goes cold during a ten-minute test**

A team building a video-encoding service runs a Claude Opus 5.6 agent against its codebase, with prompt caching turned on so that repeated prompt content is reused between requests. After each ten-minute integration test, the next request finds the cache expired.

The cause is timing. By default the prompt cache lasts 5 minutes. Claude Opus 5.6 can be more likely to run long commands or tests, and the cache can expire while one is still going.

When commands take longer than those 5 minutes, the fitting option is the 1-hour cache duration. A ten-minute test finishes well within an hour. Writes to the 1-hour cache cost more, so the team should choose it based on how long its commands really run.